A newsroom's content system streams Claude API requests with two custom tools, one for saving articles and one for saving newsletters. The developer enabled faster input delivery on the article tool, and articles now appear as they are written. Newsletters still show up only after a long pause.

`eager_input_streaming` belongs to an individual tool definition and switches off input buffering for that tool alone. In a streamed request, each user-defined tool should carry it:

```json
[
  {"name": "save_article", "description": "Save a news article",
   "eager_input_streaming": true,
   "input_schema": {"type": "object", "properties": {"body": {"type": "string"}}, "required": ["body"]}},
  {"name": "save_newsletter", "description": "Save a newsletter issue",
   "eager_input_streaming": true,
   "input_schema": {"type": "object", "properties": {"body": {"type": "string"}}, "required": ["body"]}}
]
```

One condition applies: the client must be able to handle invalid JSON, because unbuffered input loses the API's validation guarantee. Server tools such as `web_search` don't accept the field.